Anyone reusing material from the Model Context Protocol (MCP) project should check which kind of material it is, because two licenses are in play. Code and specifications fall under the Apache License 2.0, apart from exceptions approved by the Core Maintainers. Documentation that is not a specification is licensed separately, under Creative Commons Attribution 4.0 International.